**Q: Our plan handles borderline prior auth cases its own way. Where would I change the decision logic in the prior-auth-review-skill?**

Edit `references/rubric.md`. That file is where payer organizations customize the decision logic of the `prior-auth-review-skill` in Anthropic's anthropics/healthcare repository. It contains the complete decision policy matrix, which distinguishes STRICT from LENIENT enforcement when a validation check fails. Alongside the matrix are the detailed decision logic flow with pseudocode and the rules on override authority. The file also includes customization examples for three modes: lenient mode, strict compliance mode and auto-approval mode.